Reddit Ads Optimizer – Automations.app is a plugin listed in the Claude marketplace on claude.com, where its page offers an "Add to Claude" option. The plugin is built for work on Reddit Ads and, according to its listing, consists of nine read-only skills. Among the skills it includes are reddit-ads-action-plan, reddit-ads-ads-policy, reddit-ads-budget-pacing, reddit-ads-community-targeting, reddit-ads-landing-page and reddit-ads-objectives-experiments.